**`quote-build`: required and optional connections**

The `quote-build` skill in Claude for Manufacturing requires no connector and can run on the intake form and pasted cost figures. Where systems are connected, it reads the ERP (NetSuite, Infor M3, or any ERP mapped into the dataset) for standard cost, actual cost on closed work orders and purchase prices. It reads Microsoft 365 for prior quotes and templates, a planning export for shop load, and Autodesk Fusion for CAM-derived hours. The finished quote uses the plant's own template.